**`container.skills` is a list**

The `container.skills` field of a Claude API `messages.create` call is a list, so several Skills (packaged procedures that Claude follows) can be layered onto one call. Each entry names its own `skill_id` and `version`, and code execution must be enabled on the request. In this Anthropic Python SDK fragment, `first_skill` and `second_skill` are objects returned by two `client.skills.create` uploads.

```python
container={
    "skills": [
        {"type": "custom", "skill_id": first_skill.id, "version": "latest"},
        {"type": "custom", "skill_id": second_skill.id, "version": "latest"},
    ]
}
```